Thirty rounds into a session, a restaurant point-of-sale vendor's coding agent would have repeated the same reminder thirty times. The developer hesitates, picturing Claude Fable 5.1 reading a wall of duplicates, and considers sending it only once.

The pattern for Claude Fable 5.1 is a new copy each time tool results are returned. The reminder is the batching nudge, "First privately list what you need next; then request every item that doesn't depend on another's result in this one response." It is sent as a turn-scoped system message, with `role: "system"` and `clear_at: "next_user_message"`, under the beta header `mid-conversation-system-clear-at-2026-08-21`.

The duplicates never pile up for the model. The Claude API clears a copy once a later user message follows it, so Claude Fable 5.1 reads just the most recent one. Earlier copies stay in `messages` untouched.